Why would one prompt draw well over a hundred thinking tokens from Claude and another almost none? A pricing problem with two options took 90–163 thinking tokens in one test at the default effort, while a question about a capital city took 0–6 in the same test. The gap reflects two judgments that Claude makes about each request: the complexity of the input, and whether reasoning would improve the reply. Claude Platform calls this behavior adaptive thinking.